When several Claude Tag Bundles have rules for one request, the narrowest level with a match decides. In an Anthropic-hosted environment, the Slack channel's Bundles come first, and these include Bundles applied across many channels by a rule in claude.ai. Next are the workspace's Bundles, then those on the Slack defaults that span every workspace, and last the more widely attached ones, such as the organization's. Checking ends once a level has a matching domain entry (an allow or block rule) or Bundle credential. This is Agent Proxy's order of precedence, and it governs entries from the beta, Claude Enterprise-only Claude Tag API.